**Changing settings without giving up the connection pools**

Reusing existing connection and thread pools while trying different settings is a built-in capability of the Anthropic C# SDK. Picture a shared `AnthropicClient` used across an application, where one code path needs another base URL for its Claude API request. The other code paths must see no difference, and they don't, because the original object is unaffected.

```csharp
var message = await client
    .WithOptions(options => options with { BaseUrl = "https://example.com" })
    .Messages.Create(parameters);
```

The method for this temporary override, callable on any client or service, is `WithOptions`.